A medical writer at a small device company has been asked to draft a first study plan, and she wants to know which chapters it will have and in what order. If she uses the clinical-trial-protocol skill for Claude Code from Anthropic's anthropics/healthcare GitHub repository, the order is fixed. Step 2, the protocol foundation step in `02-protocol-foundation.md`, tells Claude: "Use the below table of contents exactly!" The outline opens with a Statement of Compliance and then runs through 11 numbered sections:

```
STATEMENT OF COMPLIANCE
1 PROTOCOL SUMMARY
2 INTRODUCTION
3 OBJECTIVES AND ENDPOINTS
4 STUDY DESIGN
5 STUDY POPULATION
6 STUDY INTERVENTION
7 STUDY INTERVENTION DISCONTINUATION AND PARTICIPANT DISCONTINUATION/WITHDRAWAL
8 STUDY ASSESSMENTS AND PROCEDURES
9 STATISTICAL CONSIDERATIONS
10 SUPPORTING DOCUMENTATION AND OPERATIONAL CONSIDERATIONS
11 REFERENCES
```

The table of contents follows the title page. This step itself writes the title page and Sections 1 to 6. The skill's output is a preliminary protocol only.